The statistical-analysis skill, found in Anthropic's Data Analyst plugin, tells Claude to characterize every numeric distribution it analyzes along five lines. Shape is one of normal, right-skewed, left-skewed, bimodal, uniform or heavy-tailed. Center covers the mean, the median and the gap between them. Spread is given as standard deviation or interquartile range (IQR). Outliers are described by how many there are and how extreme they are. Bounds asks whether a natural floor (zero) or ceiling (100%) exists.